**Q: If my Claude fallback entry includes `output_config` with one subfield, does it wipe out the rest of the request's `output_config`?**

A: It doesn't. The client-side refusal fallback middleware (beta) treats each subfield of `output_config` separately, using the same three rules that govern top-level fields:

| In the entry | In the retry |
| --- | --- |
| Has a value | Replaces the request's value |
| Set to `null` | Removed |
| Left out | Keeps the request's value |

So the subfield you name is overridden, or removed if you set it to `null`, and the subfields you omit keep their original values. One limit applies to streaming: the TypeScript, C#, Java and Ruby SDKs apply only an entry's `model` and `speed`, while Python, Go and PHP apply all entry fields.